An analyst covering AI startups asks for recent raises by Together AI, Character.ai and Runway ML, and the data comes back empty for companies he knows are real. The S&P Global funding-digest skill, in the anthropics/financial-services repository, addresses this case. S&P Global's identifier system resolves names to legal entities, and a brand name may differ from the legal one. The skill lists three common mismatches: Together AI is "Together Computer, Inc.", Character.ai is "Character Technologies, Inc.", and Runway ML is "Runway AI, Inc."

When a known company returns empty results, the skill has Claude check `get_info_from_identifiers` first. If that lookup fails, Claude tries the alias recorded in the skill's `references/sector-seeds.md` file, or uses the `company_id` directly.